**Q: I saw something called "risk-assessment" mentioned in one of Anthropic's plugin repos. Where does it live, and what is it for?**

It is a skill in the Operations plugin, which is published in Anthropic's GitHub repository anthropics/knowledge-work-plugins. Its instructions are in the file `operations/skills/risk-assessment/SKILL.md`. The stated purpose is to "Systematically identify, assess, and plan mitigations for operational risks." The Operations plugin is designed primarily for Cowork, Anthropic's agentic desktop application, and it also works in Claude Code. These commands install it:

```bash
claude plugin marketplace add anthropics/knowledge-work-plugins
claude plugin install operations@knowledge-work-plugins
```